**Enrollment URL or action URL: choosing a Verification Portal link**

In the beta User Profiles API, two kinds of link can send the end customer behind a user profile to the Verification Portal. The platform decides which one to create.

- **Claude Platform on AWS:** create an enrollment URL with Create Enrollment URL, `POST /v1/user_profiles/{user_profile_id}/enrollment_url`.
- **Claude API:** create an action URL instead.

One thing can blur the rule: example requests for the enrollment endpoint exist for hosts other than AWS. The example against `api.anthropic.com` is a POST with an empty body, marked by `Content-Length: 0`, and an API key sent as a Bearer token:

```bash
curl https://api.anthropic.com/v1/user_profiles/$USER_PROFILE_ID/enrollment_url \
    -X POST \
    -H 'Content-Length: 0' \
    -H 'anthropic-version: 2026-10-21' \
    -H "Authorization: Bearer $ANTHROPIC_API_KEY"
```

That request shows the shape of the call, but it does not change the guidance. A team building on the Claude API should still create an action URL.

An example also exists for Google Cloud (Anthropic managed). It places the same endpoint path after a project-specific prefix on `claude.googleapis.com`, and its Bearer token is an application-default access token printed by gcloud:

```bash
curl https://claude.googleapis.com/v1/projects/$ANTHROPIC_GOOGLE_CLOUD_PROJECT/locations/global/claudeOrganization/invoke/v1/user_profiles/$USER_PROFILE_ID/enrollment_url \
    -X POST \
    -H 'Content-Length: 0' \
    -H 'anthropic-version: 2026-10-21' \
    -H "Authorization: Bearer $(gcloud auth application-default print-access-token)"
```

Both commands end in `/v1/user_profiles/$USER_PROFILE_ID/enrollment_url` and differ only in what precedes that path and in the token they send.